An operations manager for a catering company loses part of each afternoon typing the same kinds of changes into his event-planning sheets, and he would rather spend that time deciding which bookings to take. The Smartsheet connector for Claude addresses that complaint. According to its listing in the Claude marketplace, the connector "eliminates manual data entry and repetitive updates, letting you focus on decisions while Claude handles the details." The listing describes this as AI that understands a user's Smartsheet data and can act on it, so Claude can change the data as well as read it. In practice the manager states the changes he wants in conversation, and the connector offers tools such as `add_rows` and `update_rows` for making them.